**Is "Enforce verdicts" an instant kill switch if our Inference hooks deny rules misfire in production?**

Close, but not instant. **Enforce verdicts** gates Claude on your AI security server's allow or deny verdicts in Claude Enterprise's Inference hooks. Turning it off stops every check, within about a minute, and your configuration is kept for later. Turning it on takes about a minute as well to reach every Anthropic server, and requests already in flight complete under the old setting. Enabling it requires confirming a dialog box that restates your failure handling choice.

To catch misfiring rules without affecting anyone, set **Mode** to **Shadow mode** before turning on enforcement. Your server then returns verdicts on live traffic, and a deny blocks nobody.